The **Export CSV** option at claude.ai/admin-settings/usage/projects, the spend by project or tag page under **Organization settings**, produces a file of claude.ai projects. Both kinds are included: classic projects and projects in the new projects experience. A project is listed only if it had spend in the period you choose, and that period can cover up to the last 30 days. Any project that isn't open to your whole organization shows **Private project** instead of its name. The file is one source of IDs for the beta project tag endpoints.